A junior analyst at a logistics firm tries to connect a freight-quote tool to the firm's Claude organization so the firm pays for usage. He sees nothing to choose, returns to the tool, and the developer's logs record `access_denied`. The tool uses Linked billing, a beta feature of Claude Platform OAuth. Its approval page can offer an organization only when the person has the Admin or Billing role in a Claude organization that is eligible to link. The analyst has neither role in any eligible organization, so the page had none to offer, and going back delivered `access_denied` to the app. Since that error has other causes too, the tool's message should list this as one possibility and suggest that an Admin or Billing member of an eligible organization approve.